The Discord plugin for Claude Code is installed from inside a running Claude Code session:

```
/plugin install discord@claude-plugins-official
```

Installation alone does not bring the bot online. The user must exit the session and start a new one with the channel flag, since the plugin's MCP server won't connect without it:

```sh
claude --channels plugin:discord@claude-plugins-official
```